Paying more for a longer-lived cache entry is wasted money when requests never pause long enough for the short one to expire. A tool-calling agent on the Claude API that finishes each turn in 30 seconds touches its cached prefix constantly, and every touch renews the entry. Steady production traffic behaves the same way. For both, the 5-minute TTL (time-to-live) of Claude prompt caching is the strictly cheaper setting, and the 1-hour TTL contributes nothing except its 2× write price.